**A top-tier plan doesn't cover this one**

Kenji upgraded to Max and assumed everything in Claude Code was now included. He prefers Sonnet 4.6 for reviewing a large set of legacy billing code and wants it to hold far more files at once than usual.

What he wants is Sonnet 4.6 with 1M context, meaning the 1 million token context window that Sonnet 4.6 reaches only through its `[1m]` variant. For this model, the subscription alone isn't enough on any tier. Usage credits are required on every subscription plan: Pro, Max, Ultra, Team, and Enterprise. Tokens used this way are billed to those credits.

Kenji therefore needs usage credits on his account to use `claude-sonnet-4-6[1m]`. If he would rather stay within his Max subscription, Opus 4.6 with 1M context is included on Max, Ultra, Team, and Enterprise.